**Q: I'm drafting the staff announcement for upload screening on claude.ai. Anything about timing that people won't expect?**

Yes, and you should include it. With file checks on (a beta Inference hooks feature for Claude Enterprise), a file's details go to your organization's AI security server at the moment a member attaches the file. The trigger isn't sending the message.

Consider someone who attaches the wrong spreadsheet, notices, and never presses send. For a covered upload, the details have already gone to your server: the metadata and sensitivity labels, plus the content if **Send file content** is on. Tell your members plainly that attaching is the step that shares a file's details.